**Q: What's the state object for in Claude's client-side fallback? It looked like boilerplate, so I left it out of my follow-up requests.**

It has a real job. Client-side fallback is the beta SDK middleware that retries a refused request on models from your list, and the state object is where it keeps track of which model answered in a conversation. Leave it off and nothing holds that record.

You'll see the effect on later turns: a fallback model answers turn two, yet turn three heads to the first model again, and every turn after it does too. To fix this, keep one state object for the conversation and pass that same object with each request, including all the follow-ups.